**Can I install the commercial-legal plugin and review a contract straight away, skipping setup?**

No, not while your playbook is unfilled. The first step of `/commercial-legal:review`, in the Commercial Counsel plugin from Anthropic's claude-for-legal repository, is to load your team's playbook from `~/.claude/plugins/config/claude-for-legal/commercial-legal/CLAUDE.md`. If placeholders are still present in that file, the skill instructs Claude to stop and prompt you with this message: "Run `/commercial-legal:cold-start-interview` first — I need to learn your playbook before I can review against it." The cold-start interview is the plugin's first-use conversation, about ten minutes long, that asks how your team works and writes the practice profile the review is measured against.